**Our reviewer balked at this statement for Claude Platform on AWS. Could a role holding it create new workspaces or list the others in the account?**

```json
{
  "Effect": "Allow",
  "Action": "aws-external-anthropic:*",
  "Resource": "arn:aws:aws-external-anthropic:us-west-2:123456789012:workspace/wrkspc_01AbCdEf23GhIj"
}
```

It could do neither. The star does match account-scoped action names, meaning actions that operate on the account instead of on one workspace, but the workspace ARN in `Resource` silently filters them out. `CreateWorkspace` and `ListWorkspaces` drop away like this, as do the encryption key actions and the account-scoped telemetry destination actions.

Tell the reviewer what survives, too. The role can still attach an already-registered encryption key to its own workspace through `UpdateWorkspace`, and, given a telemetry destination's ID, add or remove its own workspace there.